A developer's own proxy and certificate authority form a bypass of the Enterprise Admin Console settings for Claude Code in the terminal. When Claude Code's traffic is sent through them, the proxy is able to answer in Anthropic's place. Claude Code can then accept settings that Anthropic never sent. The developer needs no administrator access to do this, and only controls outside Claude Code limit it.